# Sequencing CA changes on a Claude Enterprise MCP tunnel

Every MCP tunnel in Claude Enterprise has room for two certificate authorities (CAs) and no more. An install is one deployment of the tunnel stack, on Helm or Docker Compose, and it depends on its CA staying active on the tunnel. Once a CA is revoked, any install still using it fails its requests immediately, and the failures last until an Owner (an Owner or Primary Owner in claude.ai) adds that CA again or you replace it. These two properties, a small limit and an instant effect, decide the order of work when setup refuses a CA.

The refusal reads `the CA that you supply is not usable`, and the rest of the message names the requirement that wasn't met. Read that part first, because meeting the requirement is the fix. When it takes a new CA, ask whether any install uses the refused one. If none does, an Owner revokes it before the new CA is added, so that the new one fits in the two available places.

The reason for the refusal then selects the procedure:

- **The CA can't issue a server certificate for that certificate's full 90 days.** Follow the procedure to replace your own CA. If the refused CA is the one in use, nothing gets revoked at this stage.
- **Any other reason.** Add the new CA to the tunnel, and only afterward supply it to setup.

A first install has one more instruction: return to the **Your own CA** part of the Helm certificate setup or the Docker Compose certificate setup, and go through it again with the new CA.